An MCP App is an interactive HTML interface that a Model Context Protocol (MCP) server returns and the host renders in the conversation. It fits multi-step workflows in which a user examines items one by one, such as approving expense reports, reviewing code changes or triaging issues. For these workflows the MCP App provides navigation controls, action buttons and state that persists across interactions.